When @Claude answers a tag in a connected chat surface, its sessions need an owner and its settings need a home. Those settings are custom instructions, a default environment, default GitHub repos, plugins, skills and the model. The object that holds all of them, owns the sessions and serves as @Claude's unit of identity is called an agent. That definition comes from the `config-guide` skill in claude-tag-troubleshoot, a Claude Code plugin in the anthropics/claude-tag-plugins repository on GitHub.